When a Skills Cookbook notebook runs under the wrong Python interpreter, it ends up with the wrong dependencies. The fix is to point the editor at the virtual environment every time. In Jupyter the path is Kernel → Change Kernel → select venv, while in VSCode it is Cmd+Shift+P → "Python: Select Interpreter" → select venv. This advice appears under the heading Jupyter Kernel Selection in skills/CLAUDE.md, part of Anthropic's claude-cookbooks repository on GitHub.